"Tool policy" in the Enterprise Admin Console holds rules for an MCP server's tools. It doesn't remove the "Always allow" button from approval cards in the Claude for Microsoft 365 add-in. The add-in can't apply tool rules, so it doesn't connect to a server that has any tool policy rule, whatever the rule's value, even "allow". Claude Desktop uses the same rules, so deleting a rule to bring the server back lets a tool that was set to "blocked" run in both Claude Desktop and the add-in.